`invalid_request_error` with HTTP status 400 and the message text `` `thinking` or `redacted_thinking` blocks in the latest assistant message cannot be modified `` is a Claude API rejection that points at the calling application. It appears when a conversation is being continued after a tool call. The cause is that the application altered the assistant's thinking blocks between receiving them and sending them back in the follow-up request, so the code that rebuilds the assistant message is the place to look.